Graduate student Mireille set Claude Code to check with her before anything touched `~/Thesis`. Later Claude opened a chapter file from that folder and no approval prompt for the path appeared, so she wonders whether her rule is broken.

She used `sandbox.filesystem.ask` (Claude Code v2.1.354 or later), which gates what sandboxed commands do with the listed paths. Some access doesn't depend on her approval. The cases that aren't blocked include Claude's file tools, commands that run outside the sandbox, and reads permitted by an applied `sandbox.filesystem.allowRead` entry at or inside the path. If Claude read the chapter with a file tool, the entry never applied.

Her platform can matter too. On Linux and WSL2, the folder where the session started, or a working directory she added, stays readable if it is at or inside the listed path. Starting Claude Code from `~/Thesis` there leaves that folder readable.